**Designing a review pipeline: five parallel Claude workers, one codebase, each with its own tweaked prompt. Will they share the cache?**

No. Prompt caching on the Claude API is a prefix match on exact bytes. N parallel workers that each assemble a slightly different prompt over the same context write N separate cache entries, and none of them reads another's. Your five workers would produce five writes.

If input cost dominates your bill, two designs convert those writes into reads. One uses fewer lanes over a shared prefix that is byte-identical across them. The other uses a single worker making N sequential passes. Timing still matters for parallel lanes: an entry is readable only after the first response begins streaming, so start one lane and release the rest after its first token.